`client.files.download` in the Anthropic Ruby SDK fetches a file that Claude generated from the Claude Files API. It takes the file's ID, and calling `.read` on the result gives the data to write out. `File.binwrite` then saves that data locally.

```ruby
File.binwrite(path, client.files.download(file_id).read)
```

In this line `file_id` identifies the generated file and `path` is a local destination picked by the developer. The method needs SDK 1.64.0 or later and no beta header.